The mobile app of a commuter rail operator never calls Claude directly. Riders' questions about delays and season passes go to the operator's own web server, which runs the Claude support chatbot code and passes the answer back. The developer wants that last hop, from server to phone, to deliver text while it is being written.

Server-Sent Events (SSE) fit this hop. SSE allows real-time streaming of responses from the server to the client, which gives a smooth, interactive experience when working with LLMs. It is one of the characteristics that the chatbot's HTTP service could have, alongside caching and context retention. In this design the Anthropic Streaming API supports streaming responses from Claude, SSE carries them from the operator's service to the app, and the app displays each chunk of text on arrival.